**Audit guide: sorting a portfolio of Claude workloads by prefix check exposure**

A platform team with many Claude workloads can sort them into groups before reading any code. The prefix check applies when thinking blocks are sent back to a model with preserved thinking, such as Claude Sonnet 5.5, and it verifies that nothing ahead of those blocks changed.

**Record the platform, but keep auditing.** The check is listed as stable on Microsoft Foundry, on Claude Models on Google Cloud (Google managed and Anthropic managed), on Amazon Bedrock and its bedrock-runtime variant, on Claude Platform on AWS, and on the Claude API. Group the workloads by who manages the history and which model is called.

| Workload | Verdict |
| --- | --- |
| Engineers working in Claude Code | No change; the product manages the history |
| Staff chatting in claude.ai | No change |
| An agent on Claude Managed Agents | No change |
| A service that calls no model with preserved thinking | No change |
| A bot whose history the Claude Agent SDK manages | No change only while the system prompt given to the SDK stays the same |
| A service that assembles its own requests | Review the code |

The Agent SDK row is the one conditional pass, so confirm that its system prompt is constant before closing it.

For the last row, edits to `system`, `tools` and old messages are the obvious things to search for. Two less visible causes belong on the list as well. One is code that skips thinking blocks whose text is empty when it replays an assistant turn. The other is code that rebuilds a saved conversation. Each has its own fix, so file them as separate findings.